**I labeled my sandbox nodes for self-hosted Claude Managed Agents under `runc`. That's enough to reserve them, right?**

Not yet. Each sandbox node needs a label and a taint:

- Label: `cma.anthropic.com/sandbox-node=true`
- Taint: `cma.anthropic.com/sandbox-node=true:NoSchedule`

The label is what the `nodeSelector` in the `runc` RuntimeClass matches when it chooses nodes for sandbox pods. The taint is the part that keeps other pods off the node, and the RuntimeClass carries a matching toleration for the sandboxes. Apply both to every sandbox node. Nodes with no other workloads are a requirement for `runc`, the standard container runtime. Agents' commands share the node's kernel there, and a kernel flaw can give an agent control of every pod on the node.